`storage.googleapis.com`, `cloudkms.googleapis.com` and `iam.googleapis.com` must be turned on in each project that will hold a bucket or key for Enterprise Frontier Safeguards (EFS, beta). Platforms serving their own customers on Claude models on Google Cloud (Google managed) do this before creating those resources:

```bash
gcloud services enable \
  storage.googleapis.com cloudkms.googleapis.com iam.googleapis.com \
  --project=BUCKET_PROJECT_ID
```

Each bucket needs a globally unique name, and neither its name nor its location can be changed later.